**Q: We're designing state management for a Zoom Video SDK app in Flutter. How should we track participants and streams, and what about people dropping off and reconnecting?**

The Zoom plugin's Video SDK Flutter preflight runbook, in the anthropics/knowledge-work-plugins repository, gives three rules for event and state handling.

Participant state should be keyed by user/session IDs. For video, audio and share streams, the app should reconcile the transitions between subscribing and unsubscribing. Reconnect events and device-change events should be treated as "first-class state transitions", which means your state model handles them as full transitions in their own right.

These rules make up the runbook's fourth step. They follow from an earlier check in the same runbook, which asks you to verify that UI and state are driven by session events and not by meeting semantics.